**Q: An episode in my Claude agent eval took far longer than the others, and I can't work out whether to blame the model or our search tool. What was I supposed to log?**

A breakdown per call. Episode totals lump everything together, which makes a slow tool indistinguishable from a slow model. In an agentic eval, record tokens, cost and timing for each model call and for each tool call, in addition to the episode-level figures. With that in place, you can open the slow episode and see whether the time went to a Claude API request or to the search tool. Add the logging to the runner now, since a total alone cannot be split up afterwards.